**Q: I'm reading `result.error.type` on failed Claude Message Batch requests and all I ever get is "error". Where's the real failure information?**

It's one level deeper. In the Claude API, a result with `type: "errored"` has an `error` field that is an `ErrorResponse`. That wrapper has its own `type`, which is `"error"`, plus a nested `error` object (an `ErrorObject` with `type` and `message`) and a `request_id` that is either a string or null. The category you want is at `result.error.error.type`. An errored line has this shape:

```json
{"custom_id": "request-7", "result": {"type": "errored", "error": {"type": "error", "error": {"type": "invalid_request_error", "message": "Invalid request"}, "request_id": null}}}
```

Let your code accept a null `request_id`.